Under **Setup tokens** on the correct tunnel's page, an Owner (Owner or Primary Owner) revokes each setup token that you got while correcting a Claude Enterprise MCP tunnel domain or ID. Tokens that are already revoked need no action. The page opens from **Organization settings > Tunnels** in claude.ai. Helm installs have one more task, which is deleting any `tunnel-setup` Secret. This step is done after every such correction.